A game studio generates character dialogue from a TypeScript tool and from a Go service. On a laptop whose region is set only in the AWS config file, the TypeScript tool runs fine while the Go service fails with an error.

The beta Claude Platform on AWS clients look for a region in steps. First comes the option passed at creation: `aws_region` in Python, `awsRegion` in TypeScript and PHP, `AWSRegion` in Go, `.region()` in Java and Rust, and `AwsClientOptions.AwsRegion` in C#. If it isn't set, the client reads the `AWS_REGION` environment variable. Every SDK except Java then tries `AWS_DEFAULT_REGION`. The TypeScript and Rust SDKs then check the AWS config file. Java reads the environment only through `AwsBackend.fromEnv()`.

That config-file step rescued the TypeScript tool. For Go, the studio sets `AWSRegion` or exports its workspace's region:

```bash
export AWS_REGION='us-west-2'
```